To give a running Anthropic Python SDK tool runner a server tool, meaning one the API executes, supply its raw definition, such as `{"type": "web_search_20250305", "name": "web_search"}`. The runner won't execute a raw definition; it answers a call to one with a "not found" error result plus a warning. Any function tool sharing that name immediately stops being run. For an `mcp_toolset` definition, the server must also be in `mcp_servers`, which this method leaves untouched. The method is `runner.add_tools()`, available with the `inline-tools-2026-09-15` beta.